Halfway through a lesson, a language-tutoring app needs its agent to take on an extra instruction, and the developer goes looking for a way to rewrite the system prompt of the live session. In Claude Managed Agents that prompt can't be changed there: the `system` field on the agent definition sets the top-level system prompt, and it is fixed for the session's lifetime.

What the developer can do is add to it. A `system.message` event appends privileged system-level context to the session as a `role: "system"` turn, and the original prompt is not replaced. The tutoring app can keep its lasting teaching instructions in `system` and send the new instruction as a `system.message` through `POST /v1/sessions/{id}/events`. The event works only when the agent's primary model supports it; Claude Sonnet 5.5 and later do, and Claude Sonnet 5 does not.